**Async tools are marked as not HIPAA eligible. If I leave them off, does my Managed Agents session become eligible?**

Leaving them off changes nothing here. Async tools, the beta feature in Claude Managed Agents that lets an agent respond to messages while tool calls run, are not eligible for HIPAA, and that ineligibility applies to all Managed Agents sub-features. It isn't something that enabling `async_tools` introduces.

Don't confuse this with zero data retention (ZDR), which is a separate status. The ZDR status is also "not eligible," but it carries an exception for self-hosted Managed Agents under Legacy ZDR. The HIPAA status lists no such exception.